A `request completed` line with status `200` or `202` is the go-ahead for stopping a departing install of a Claude Enterprise MCP tunnel, provided it appears in the `mcp-proxy` log of an install that remains. Repeat a test tool call until you see it. Run the log command with the remaining install's own cluster context, name and directory. Skipping the test is allowed only when calls already fail on every install.